The maintenance window at a theater ticketing company is short, and its engineer wants no startup failure when the seat-inquiry agents move from 0.14.0 to 0.20.0. For self-hosted Claude Managed Agents, the changes for releases this old include one thing to remove and one thing to add.

**Remove** `inference.attribution`, or its variable form `CMA_INFERENCE__ATTRIBUTION`. This applies when upgrading from 0.15.0 or earlier. If either is left in place, the server doesn't start.

**Add** an encryption key by setting `CMA_STORE__CREDENTIALS_ENCRYPTION_KEY`, one of the database settings. This applies when upgrading from 0.14.0 or earlier, because newer servers need the key to start.

The company is on 0.14.0, so it makes both changes. If it had no encryption key before, its stored credentials don't work until the engineer runs `cma-server reseal` after the upgrade.